Not every Sign in with Claude OAuth app (beta) follows the standard route of testing and then submitting for review in the Claude Console. Ask four questions first. Does the app also offer Linked billing? Will only your organization's members sign in? Does Anthropic invoice your organization? Is your default workspace in the EU? A yes to any of them means publishing and later changes work differently. The cases are known as Linked billing, organization-only apps, invoiced billing, and an EU default workspace.